**Q: Two annoyances with Claude Code: sometimes it builds something other than what I pictured, and every new session it digs up the same fact again. Are these separate problems?**

They share a cause. In both cases Claude is missing information it can't get from reading the repo, and the fix is to tell Claude what it can't see.

That information might be a decision your team made in a meeting, a deploy process that lives in one person's head, or the environment variable your integration tests need. A preference between two reasonable approaches also counts, so state it up front in your prompt. Before writing something down, ask whether Claude could find it by reading the code and whether it would actually go and look. If both answers are yes, leave it out.